**How to assemble the report after a measured latency search**

You have compared many speed changes (levers) for a Claude API workload on an eval, and the user needs a report. Build it in this order.

1. **Start from the standard skeleton.** The measured search reuses the report layout of the general latency-optimization workflow, called "What to hand back". It does not define a separate format.

2. **Show every configuration under the results.** A configuration is one combination of model, effort and thinking. Use either a plot or a table, and include all of them.

3. **Put the options table where the report describes what was tried.** It needs a row for each lever you looked at, with five columns: `Option | What it moves | Status | Result: seconds, quality, cost | Note`.

4. **Add "the rules written beforehand".** The search writes five decision rules down after the baseline run and before the changes are compared. This section lists them, together with the budget that was approved and the amount actually spent.

5. **Add "combinations by configurations".** A combination is a set of changes switched on together and tried on the best configurations. The section states what the first pass dropped, the number on which each drop was decided, and what was left out.

Steps 4 and 5 are the two sections that the measured search adds to the standard report. Steps 2 and 3 fill places that the skeleton already has.